**Q: If I use the mcp-builder skill on my existing v1 TypeScript MCP project, is Claude instructed to upgrade it to v2 on its own?**

No. When a project already uses v1 of the MCP (Model Context Protocol) TypeScript SDK, `@modelcontextprotocol/sdk`, the mcp-builder skill in Anthropic's anthropics/skills repository instructs Claude to continue with v1 unless the user asks to migrate.

Before continuing, Claude is told to inform the user once, in a sentence or two, of three things: v2 (`@modelcontextprotocol/server`) is the current stable release, v1 receives only bug and security fixes, and this command migrates the project:

```
npx @modelcontextprotocol/codemod@latest v1-to-v2 .
```

The decision to migrate stays with the user.